Fatima manages the office at an architecture practice and asks Claude to write the monthly all-staff recap, but Claude has no access to her chat, inbox, calendar or files. She wonders whether the job can go ahead.

It can, under the company newsletter guide in the internal-comms skill of Anthropic's anthropics/skills GitHub repository. The guide lists Slack, email, calendar, documents and external press as things to use, and it covers the case where access is missing. Claude can let the user know directly that responses would be better with access, and it can ask the user what they want to cover.

The work is then different: it is mostly polishing the user's material and fitting it to the newsletter format. Fatima supplies her list of topics, and Claude shapes it into the bullets.